**Q: `/tabular-review`, corporate-legal plugin: what happens if a cell comes back with a category that isn't in my list?**

The normalization pass catches it. In the `/tabular-review` skill from the anthropics/claude-for-legal repository, a `classify` column has a fixed `options` list in its schema, for example:

```yaml
- id: assignment
  type: classify
  options: [silent, consent_required, consent_not_unreasonably_withheld, freely_assignable, assignable_to_affiliates]
```

After the per-document sub-agents finish, Claude checks each `classify` column to confirm that every value marked `answered` appears among that column's options. An outlier is either re-classified into one of the listed options or bumped to `needs_review`, the state meaning that a human must make the call.